**Getting a map of what is inside a Synapse project**

*I thought Claude's Synapse.org connector was just a search box. Can it show me how a project is laid out?*

It does more than search. Through the Synapse.org connector, authorized users can have Claude show the hierarchy of folders, files, tables and datasets within a Synapse project, which helps with organizing and monitoring data assets. Two prompts that fit this use are "Explain the files and folders in the public AACR Project GENIE project" and "Give me a quick overview of the data assets in the SEA-AD challenge project with agentic track (syn66496696)?" The access controls defined for each project determine what you are able to see.